**Q: Snapchat Marketing API reporting calls. Anything in the Snapchat Ads – Automations.app plugin for those?**

Yes, the snapchat-ads-api-report-plan skill. It is one of the 12 skills in Snapchat Ads – Automations.app, a plugin in the Claude marketplace on claude.com. The listing gives it two jobs. First, it drafts reporting requests for the Snapchat Marketing API. Second, it checks four aspects of the reporting: stats grain, windows, pagination and spend units. So if you need a request written, or want its grain, windows, paging and spend units looked over, snapchat-ads-api-report-plan is the skill for that.